**Comparison: Mutiny's Early LLM Features and Its Agent-First Platform**

Mutiny, a startup whose product generates branded sales assets, has used large language models in two distinct ways. Anthropic's case study treats the arrival of Claude Opus 4 as the event that changed what the company decided to build.

| | Early integrations (from 2022) | Agent-first platform |
|---|---|---|
| Scope | Separate tasks: pulling styling from a website, generating text variations for different target companies, basic research | The entire creation experience |
| Control | Well-defined guardrails needed for each task | The agent makes visual decisions independently |
| Combination | Tasks could not be combined in new ways | Research, brand building and design are reached through tools |

Co-founder and CTO Nikhil Mathew summarized the newer design this way: "The agent is now multimodal and has tool-based access to do research, build the brand, and design the entire experience."

Moving from the left column to the right involved more than swapping models. Mutiny rebuilt its core creation experience on an LLM-native data model and aligned it with coding principles and frameworks like Tailwind that, according to the case study, Claude performs well on. The outcome, in Mathew's words, was an agent able to "produce a wide range of well designed outputs on the first try."

The agent-first platform splits its work among three specialists, named the Brand Agent, the Research Agent and the Creative Agent. The case study reports that Claude Opus 4.7 powers each of them.

People remain part of the process, since the architecture emphasizes collaboration between humans and agents. Mathew said that all generated output is 100% editable in the browser, can stream in real time and is fully multiplayer, which lets multiple people and agents share a single workspace.